**Seeing re-serialization happen**

A lossy round trip through an app's internal message types can alter earlier turns before they return to the Claude API, and preserved-thinking models like Claude Sonnet 5.5 then drop the later reasoning or reject the request. Recordings made from those internal types conceal the alteration, so they mislead the investigation. Only the outgoing JSON shows it. Where you can, attach the recorder at the HTTP layer, using a proxy, a logging transport or a hook in the SDK.